Paul, a head of product, is on his fourth rewrite of a prompt. His quarterly deck from Claude Cowork still feels thin, and so far Claude has seen only one folder on his desktop.

The wording is probably not the bottleneck. When Claude Cowork builds a deck from someone's tools, what comes back is mostly determined by what Claude is allowed to read. One more connected source usually improves the deck more than another rewrite of the prompt. Paul's setup time is better spent on access to three things: the channels where the quarter was discussed, the folder with the finance report, and the dashboards he wants checked. Slack and Google Drive connect through connectors, and Claude in Chrome reads live dashboards such as Looker and Delighted.